**Choosing who a federation rule's tokens act as**

Access tokens minted through a Claude API federation rule act as a service account, and the request that creates the rule has to say which one. It does so with two keys, the account's `svac_` ID and a fixed type: `{"service_account_id": "svac_...", "type": "service_account"}`. Workspace membership is not checked when the rule is created, but token exchange is rejected unless that account is a member of the resolved workspace (it is implicitly a member of the default workspace). In the body sent to Create Federation Rule, this object is the `target` field.